# HIPAA-ready access to the Claude API: the agreement and the error

HIPAA readiness is one of Anthropic's data handling arrangements for the Claude API. It rests on a Business Associate Agreement (BAA). Eligible organizations can accept Anthropic's standard BAA in the Claude Console. An organization that requires negotiated or custom terms contacts the Anthropic sales team instead, and Anthropic executes the BAA and switches on HIPAA readiness for that organization.

Once signed, the BAA is the official source of truth for which features are covered. On either setup path, four things need checking before protected health information (PHI) passes through a feature:

- the signed BAA
- the HIPAA Implementation Guide at `https://trust.anthropic.com/resources`, which shows covered features and gives detailed configuration and compliance requirements
- the feature eligibility table in Anthropic's API data retention documentation, which marks whether each listed feature is eligible
- Anthropic's PHI handling guidelines, for features that restrict where PHI can appear

The API also refuses some requests. For a HIPAA-enabled organization, a `400` response like this one means that the request includes ineligible features:

```json
{
  "type": "error",
  "error": {
    "type": "invalid_request_error",
    "message": "The requested features are not available for HIPAA-configured organizations: code_execution."
  }
}
```

The refused features appear by name in the message, here `code_execution`. Removing them and retrying resolves the error. A workload that needs them and doesn't require HIPAA readiness belongs in a separate organization.

This error works as evidence in one direction only. Receiving it shows that a named feature is ineligible, but a successful response doesn't show that the BAA covers what the request used. Coverage is established by reading the BAA and the supporting material ahead of sending PHI.